**Allow for this task and Allow for all tasks**

**Allow for this task** and **Allow for all tasks** are the longer approvals that Claude Desktop 20.12914.0 or later offers in a task or chat when Claude calls a write tool of the local Microsoft 365 connector. The first covers the tool for the rest of the current task. The second also covers later tasks and the runs of scheduled tasks in the Claude tab, unless an administrator sets `mcpScheduledTaskApprovalLifetimeDays`. Neither is offered for the eight send tools, `outlook_delete_event`, `outlook_respond_to_event` or `outlook_set_vacation`. After either choice, text Claude reads can trigger the tool unprompted.